Say you started self-hosted Claude Managed Agents with `COMPOSE_FILE=docker-compose.yml:docker-compose.oidc.yml` to try the console through the mock sign-in provider, and you now want to adjust a server setting. Make the change in `compose.config.oidc.yaml` and leave `compose.config.yaml` alone. Then run `docker compose restart cma-server` to apply it, from a terminal where `COMPOSE_FILE` has been exported. Keep only throwaway data in this stack, as the mock provider hands out administrator tokens to anyone who reaches it.